`except ValueError:` placed around `client.messages.stream(...)` has a narrow scope in the Anthropic Python SDK. It handles tool input JSON that the SDK could not parse while the stream was being iterated. API errors are not `ValueError`, so they propagate past this clause and are never retried by it.

```python
# inside a `while True:` tool loop
try:
    with client.messages.stream(model="claude-opus-5-6", max_tokens=64000,
                                tools=tools, messages=messages) as stream:
        for event in stream:
            pass
        response = stream.get_final_message()
    json_retries = 0
except ValueError:  # unparseable tool JSON only
    json_retries += 1
    if json_retries > 2:
        raise
    continue
```